**Q: I read that the Claude Cookbook's cheap multi-model claims agent wrongly denied a claim. I'm guessing Haiku missed something, since it's the cheapest model there?**

The Haiku subagents did their job. In the saved run of "Cost Optimization on the Claude API" (August 9, 2026), they surfaced what the decision needed, including that the unauthorized driver was the policyholder's son living at home.

The fault lay in the rule card, the condensed version of the underwriting manual that served as the Sonnet decider's system prompt. It listed the relevant exclusion but dropped the exception that the manual attaches to it. Working without the manual, Sonnet denied claim CLM-003 in both trials, although the full manual would have approved it.